**In Python the summary block from Claude came back with `None` as its content. Will echoing it in my next request wipe the earlier context?**

It won't. In threshold compaction on the Claude Messages API (beta `compact-2026-01-12`, edit `compact_20260112`), a `compaction` block with `null` content, which Python shows as `None`, means that no summary was generated. The API ignores such a block, and nothing has been compacted.

The risk is on your side: if your code deletes older turns whenever it sees a `compaction` block, it would throw away history that has no summary to replace it. Keep the original messages. With `pause_after_compaction` set, the API still pauses when it writes no summary, so you can meet an empty block at a pause as well.